A home-brewing calculator has Claude read beer recipes from forums and rescale them. Its developer wants each page passed along without being trimmed first, and has tried adding `"allowed_callers": "direct"` next to `model` and `max_tokens`.

The name is right, but the shape and position are wrong. The trimming is dynamic filtering, used by `web_fetch_20260209` and later versions of the web fetch tool: Claude 4.6 and later models and Claude Mythos Preview can run code that filters fetched content before it enters the context window. To disable it, `allowed_callers` takes the array `["direct"]` and sits inside the tool definition. With the Python SDK:

```python
import anthropic

client = anthropic.Anthropic()

response = client.messages.create(
    model="claude-opus-5-6",
    max_tokens=4096,
    messages=[
        {"role": "user", "content": "Scale https://example.com/article to 10 liters"}
    ],
    tools=[
        {
            "type": "web_fetch_20260318",
            "name": "web_fetch",
            "allowed_callers": ["direct"],
        }
    ],
)
```

Filtering exists to reduce token consumption, and `max_content_tokens` on the same tool limits large fetches.